A veterinary clinic's intake tool sends pet X-ray photos to Claude Opus 4.6, draws boxes at the positions Claude returns, and tells the model to post "still working" every few steps. Its per-visit cost sheet was built from last year's usage.

Moving this Messages API code to Claude Opus 5.6 involves three steps that apply only when you start from Claude Opus 4.6, Claude Opus 4.5 or Claude Opus 4.1:

- Allow for higher token counts in limits and estimates. Claude Opus 5.6 costs less per token than those three models, but the same text can take more tokens.
- Recheck costs and coordinates, because the tool sends images.
- Replace the forced status messages with progress updates.

If the last change edits `system`, apply it in new conversations. Teams coming from Claude Opus 4.7 or later, or from a Sonnet model, don't have these three items.